**`speeds[]` on Get Token Usage By Dimension**

`speeds[]` filters the Claude API's beta endpoint `GET /v1/organizations/analytics/usage` by inference mode. The optional array accepts two values, `fast` and `standard`, so a token usage report can be limited to either mode. The related grouping dimension is `group_by[]=speed`, which breaks the usage out into per-mode values. The request below includes only fast-mode usage.

```
GET /v1/organizations/analytics/usage?starting_at=2026-03-01T00:00:00Z&speeds[]=fast
```